**Code review: logging the workspace on Claude API calls (Python SDK)**

The change under review records the workspace, meaning the subdivision of the organization in which a request runs, for a Messages API call:

```python
client = anthropic.Anthropic()

response = client.messages.with_raw_response.create(
    model="claude-opus-5-6",
    max_tokens=1024,
    messages=[{"role": "user", "content": "Hello, Claude"}],
)
workspace_id = response.headers.get("anthropic-workspace-id")
print(f"Workspace ID: {workspace_id}")
```

**Accessor: approved.** Going through `with_raw_response` is the way to reach `response.headers`, and the header name is spelled correctly.

**Credential: please confirm.** The setup notes should state that `ANTHROPIC_API_KEY` holds a key scoped to one workspace. An Admin API key is the wrong credential for this call.

**Missing header: needs handling before reuse.** The description proposes applying this logging to every API call in the service. The header will not always be present. Admin API requests lack it because their credential resolves to no workspace, and so do requests that fail before authentication completes, such as a 401 error. The log format should allow for an empty value in those cases.

**Why the field is worth keeping.** The ID establishes whose usage, cost and rate limits absorbed the request. It joins to `workspace_id` in Usage and Cost Analytics API rows and to `scope` on Developer API keys in the Admin API, and the default workspace uses the same ID in both places. It also helps whoever is on call find related files, message batches, skills or sessions: they get the workspace's name from the Workspaces page in the Claude Console, then select it in the workspace picker on a page like Files.